A developer at a tutoring company has just added Zoom meetings inside the company's web app, and the first test join fails. She has an afternoon set aside for stepping through code, but a colleague suggests ruling out the common causes first.

The Meeting SDK 5-Minute Preflight Runbook fits that moment. It lives at `skills/meeting-sdk/RUNBOOK.md` in the partner-built Zoom plugin of Anthropic's knowledge-work-plugins repository, and it is a checklist to run before deep debugging so that high-frequency Zoom Meeting SDK failures get caught quickly. It walks through integration mode, signature, join payload, browser prerequisites, routing and quick probes.

The runbook calls itself a recommended operational convention, not a required skill file. The standard entrypoint for an agent skill is `SKILL.md`, which also serves as a navigation convention for larger skill docs.